**Q: I'm looking for the special validation value to put in my KMS key policy on Claude Platform on AWS. Where is it, and when would I learn the policy is wrong?**

There is no separate validation value on Claude Platform on AWS. Your organization's own customer-managed encryption key (CMEK) is validated against the Workspace's own `compartment_id`, the identifier of its encryption compartment, which appears in the Workspace object. If your key policy uses the compartment condition, add that value to the condition before attaching the key.

Validation runs when the key is attached through `external_key_id`. A key-policy problem is therefore reported as an error on the request that attaches the key.